**One theme per Claude Code session**

A theme, set by a mod through `$.theme.set`, is something a Claude Code session has only one of. When several mods set a theme, a call from one replaces what another set, backdrop included. So if a mod's shader backdrop is missing from a new local session in the Desktop app's Code tab, turn off every other mod that sets a theme and start another new session. The `Shader` element also requires Claude Code v2.1.326 or later in the Code tab.